Janak Sevak, of Applied AI at Anthropic, speaks after Asana's Tony Chang in the on-demand webinar "How Anthropic and Asana transform work at scale with AI agents." His part presents patterns drawn from numerous customer implementations. The session then concludes with a Q&A, billed as live, in which both speakers take questions about implementing AI agents at scale.